**Claude Marketplace and committed Anthropic spend**

Claude Marketplace lets customers use a portion of their committed Anthropic spend, meaning the spending they have committed to Anthropic, on agents and products from other companies. Anthropic names CrowdStrike, Cursor, Harvey, and Snowflake as examples of those companies. The arrangement applies to a portion of the commitment. Claude-powered agents and products make up one of the three categories in Claude Marketplace, alongside connectors and plugins and service partners.